Having won approval for an agent that triages maintenance requests, a property company's solutions architect plans to finish all the interviews first and only then begin sketching the system. She asks what the stage before building should contain.

In Anthropic's forward deployed engineering (FDE) playbook of December 7, 2026, "How Anthropic's engineers turn ideas into AI agents," this stage is Phase 2, Discover and design. It begins once a use case has passed prioritization. The FDE team runs discovery and design together rather than in sequence, because each sharpens the other.

Phase 2 holds four of the playbook's 13 steps:

- 02 Discover the use case
- 03 Design the agent architecture
- 04 Design the agent platform
- 05 Design the acceptance criteria